**Q: If I turn on host approval for a scaffolded merchant agent, my host code takes over writing the change to the platform, doesn't it?**

A: No. In a merchant agent scaffolded by `/scaffold-commerce-agent` (commerce-builder plugin, anthropics/commerce-agents), the backend's `apply_change` performs the platform write whether or not host approval is on. What host code does under host approval is set the approval mark on the staged change, as `change_action` does in the reference.

The agent's config carries two related settings, `require_host_approval` and `approval_surface`. The decision record, which the command writes into the project's `CLAUDE.md`, states who enforces approval. The plugin's commerce-merchant-operations skill covers this area.